"Always ask" is a setting for a connector tool that has Claude ask you before it uses that tool. The setting affects scheduled tasks in Claude Cowork, which run automatically at a cadence you choose. If a scheduled task uses a connector tool set to "Always ask," the task may wait for your answer, or it may finish without the tool.